**Q: I keep guessing at module paths in `rmcp`. What does the `use` block look like for an MCP server that exposes tools over stdio?**

The Rust Model Context Protocol (MCP) weather server, built on `rmcp` 3.4, puts this import at the top of `src/main.rs`:

```rust
use rmcp::{
    ErrorData, ServerHandler, ServiceExt,
    handler::server::{router::tool::ToolRouter, tool::schema_for_output, wrapper::Parameters},
    model::*,
    schemars::{self, JsonSchema},
    tool, tool_handler, tool_router,
    transport::stdio,
};
```

In that list, `Parameters` unwraps the arguments a client sends to a tool, `schema_for_output` builds the JSON Schema a tool advertises for its results, and `stdio` is the standard input and output transport. The same file also imports `anyhow::Result`, `serde::Deserialize`, `serde::de::DeserializeOwned` and `serde::Serialize`. The project enables the `server`, `macros` and `transport-io` features of `rmcp`.